Two bug reports land on the same morning for a podcast show-notes generator built on the Claude API. In one, the notes give the wrong year for a well-known film release. In the other, they say the guest loves remote work, though the transcript has her criticizing it. The team files them as unrelated.

Both fall under one term: hallucination. It covers generated text that is factually incorrect, like the wrong year, and text that is inconsistent with the context the model was given, like the reversed opinion. Even the most advanced language models, Claude among them, sometimes produce it, and it can undermine the reliability of an AI-driven product.

Treating both reports as hallucinations points to shared remedies: let Claude admit uncertainty, have it cite transcript quotes for its claims, and restrict it to the provided transcript. These reduce the errors but don't remove them entirely.